**Writing an incident runbook: how far does a storage failure spread?**

We serve a dozen customers with Enterprise Frontier Safeguards (EFS). Most run on our bucket and key, and two hold their own. I want to describe the impact of each kind of failure correctly.

**Answer:** The reach depends on whose resource fails. When your platform's key or bucket fails, every customer whose traffic uses them is affected, which in your case means all the customers on the shared setup. When a customer's own key or bucket fails, the effect usually stays with that one customer. Keep the word "usually" in the runbook, because the isolation of a customer-side failure is the typical outcome and not a guarantee.